**Beta header is set, Claude Opus 4.8, `display: "summarized"`, no estimates. Why?**

That combination doesn't produce them. The `thinking-token-count-2026-05-13` beta header adds `estimated_tokens`, an approximate count of reasoning tokens, to streamed `thinking_delta` events, and whether you receive it depends on both the model and `display`.

Claude Opus 5.6 and Claude Sonnet 5.6 send estimates with any `display` value, `"summarized"` included. Other models, such as Claude Opus 4.8, send them with every value except `"summarized"`.

To get a count, either move to a different `display` value that your model supports, or keep `"summarized"` and use Claude Opus 5.6 or Claude Sonnet 5.6. On those two models, the summary itself arrives only after the reasoning ends.